Devon, a night-shift hospital porter, has a tax form he can't make sense of, no idea when things are due, and a suspicion he may need to talk to a real professional. Before adding anything to Claude, he wants to know what the TaxAct plugin actually contains.

The TaxAct listing in the Claude marketplace names eight tools, the individual functions the plugin provides:

```
compare_filing_costs
estimate_taxes
connect_with_expert
tax_document_checklist
ask_tax_question
find_interview_topic
tax_deadlines
explain_tax_document
```

Going by the names, `explain_tax_document` matches his confusing form, `tax_deadlines` matches his question about dates, and `connect_with_expert` matches his wish to reach a specialist. The other five are `compare_filing_costs`, `estimate_taxes`, `tax_document_checklist`, `ask_tax_question` and `find_interview_topic`. Devon can add the plugin from claude.com/marketplace/plugins/taxact with the "Add to Claude" button.